**Which self-hosted option does the ZDR exception cover?**

One exception exists to the rule that Claude Managed Agents (beta) is ineligible for zero data retention, or ZDR, and it is easy to attach it to the wrong product. Hosting just the sandbox, while Anthropic operates the agent, is the arrangement called self-hosted sandboxes, and it is not the exception. A session's transcript remains stored until you remove it. The exception applies under Legacy ZDR to the offering that places the whole service on your infrastructure, which is named self-hosted Claude Managed Agents.